**Q: Do I write the workflow program myself and host it somewhere? Trying to work out my share of the job with dynamic workflows in Claude Managed Agents.**

You do neither. The agent writes the workflow, a program that runs many agents in phases and merges what they produce. The server then executes it in the background, and that execution is called a workflow run.

After you enable the feature on the agent, two tasks remain for you. First, say in the agent's system prompt when it should start a run. Second, track progress by reading the `workflow_run.*` events on the session's event stream. Dynamic workflows arrived in beta on October 9, 2026, under the `managed-agents-2026-04-01` beta header.